**`io.modelcontextprotocol/events` and `eventsListChanged`**

`io.modelcontextprotocol/events` is a label reserved for the Events extension of the Model Context Protocol (MCP), the extension that lets clients subscribe to things happening in upstream systems. `eventsListChanged` is a field of the notification filter used with `subscriptions/listen`, and it is reserved for the same extension. SEP-3415, the Events proposal created on 2026-10-05, makes both reservations. Its status is Final, and it does not reflect protocol changes made after finalization.